"Drift Signals to Watch" is the closing part of the macOS Reference Map, a file in the partner-built Zoom plugin for Claude. It names two signs of change in the Zoom Meeting SDK for macOS. One is frequent growth in the `globals*` pages of the API reference and in the controller interfaces. The other is that AI Companion and smart-summary-related surfaces have been added across recent versions.